`MaxConcurrentCalls` in Go, `maxConcurrentCalls` in TypeScript and `max_concurrent_calls` in Python set the number of a session's tool calls that `EnvironmentWorker` may run at the same time in a self-hosted Claude Managed Agents environment (beta). The default is 1, which makes calls sequential. Raising it allows calls from different session threads to run concurrently, and your tools then have to be safe to call concurrently. The value that turns the limit off differs by language: `-1` in Go, `null` in TypeScript and `None` in Python.